`/math-proof:siege`, a skill of the math-proof plugin for Claude Code, decides between a new run and a resume by looking for DIR/state.md in the run directory DIR. When that file already exists, the invocation is a resume. The skill first confirms that DIR/problem.md holds the same problem as the one given, comparing text while ignoring whitespace and line-ending differences, or using `cmp` for a file. It then picks up at the phase that state.md records. Steps whose output files exist are never redone, and DIR/problem.md is never rewritten.